Asking a model to settle on one approach, stick with it, and reopen a decision only when new information directly contradicts its reasoning is a way to limit long deliberation. The prompt can add that changing course later is fine if the chosen path fails. A developer who prefers a setting over wording can reduce `effort`, which cuts thinking and token usage overall. Both controls address a tendency of Claude Opus 4.6, which might think extensively enough to run up thinking tokens and delay its replies.